# Checklist Before the First Request of a Conversation

Much of what keeps preserved thinking intact is settled before anything is sent. On the Claude API, models such as Claude Fable 5.2, Claude Mythos 5.2 and Claude Haiku 5.5 sign each `thinking` block against the `system` prompt, the `tools` and all prior messages, so whatever the first request contains has to be repeatable on every request that follows.

**Prompt**

- [ ] Search `system` and the opening message for values that vary by session or request: date and time, user or account line, working directory, environment, instruction files only you control, feature flags, model and client version. Move them out.
- [ ] State those values once in the first user turn, or in a `role: "system"` message appended after it.
- [ ] Plan to send later changes as appended deltas, for example "Primary working directory: /repo/worktrees/x (was /repo)".
- [ ] Limit the code paths that render the prompt again to a new conversation, a user-invoked reset, and a post-compaction request that carries no thinking blocks. Log each as a declared boundary so that a diff there is not read as a defect.

**Tools**

- [ ] If the conversation might ever use tools, include at least one tool without `defer_loading: true`. A request in which all tools are deferred can return a 400.
- [ ] For a small fixed set, assemble the whole `tools` array now and mark tools that may not be ready with `defer_loading: true`. When the tool search tool is in the request, leave unavailable tools out instead.
- [ ] Save the array exactly as sent, replay it each time, and never edit an entry.
- [ ] Read every description and schema for refreshed tokens, dates, live listings and version strings. That text is fixed for the conversation's lifetime, and a changing value inside it amounts to a re-render.